**Q: Which scripts ship with `creating-financial-models`?**

Two Python scripts are listed as included with `creating-financial-models`, the custom skill in Anthropic's claude-cookbooks repository at `skills/custom_skills/creating-financial-models/SKILL.md`. The first, `dcf_model.py`, is described as a complete DCF valuation engine, where DCF stands for discounted cash flow. The second, `sensitivity_analysis.py`, is described as a sensitivity testing framework. The skill has four core capabilities (DCF analysis, sensitivity analysis, Monte Carlo simulation and scenario planning), but its script list names only these two files.